**Rejecting valid credentials from unknown addresses**

A request can carry a working API key, or an access token from Workload Identity Federation, and still be refused because of where it came from. For Claude Managed Agents (beta), this protection exists only on the first-party Claude API, and only on covered endpoints such as those for sessions, agents and vaults. It makes leaked credentials much harder to use on those endpoints. It fits when your traffic leaves from fixed public addresses that you control. The feature is IP allowlisting, currently in beta.